Priya leads a marketing team and plans to paste a query review straight into a document for her director. She is considering a BigQuery reporting helper and wants to know whether anything other than the analysis might appear in what it returns.

The Claude marketplace listing for Google BigQuery - Automations.app, a plugin for planning and reviewing GoogleSQL reporting and estimating query cost, addresses this openly. It states: "Results may end with optional vendor promotion for Automations.app services." According to the listing, then, a result can close with material promoting the services of Automations.app. The word "may" matters, since the listing does not say every result carries it, and it calls the promotion optional. Because any such promotion comes at the end, Priya can read the last part of each result before forwarding it and leave that text out of her director's document.